**The doubled `error.error` path in batch results (Python)**

`result.result.error.error.type` is how Python SDK code reaches the error type of an `errored` result from Claude's Message Batches API; `error` really does appear twice. A value of `invalid_request_error` means the request body must be fixed before it is sent again. A server error allows a direct retry with no change.

```python
import anthropic

client = anthropic.Anthropic()

for result in client.messages.batches.results("msgbatch_01HkcTjaV5uDC8jWR4ZsDV8d"):
    if result.result.type == "errored":
        if result.result.error.error.type == "invalid_request_error":
            print(f"Validation error {result.custom_id}")
        else:
            print(f"Server error {result.custom_id}")
```